Claude Mythos 5 (`claude-mythos-5`) was launched on June 9, 2026 for participants in Project Glasswing. Its companion release that day, Claude Fable 5 (`claude-fable-5`), was Anthropic's most capable model open to all customers. Claude Fable 5 came with a data handling condition: it required 30-day data retention, and it was not available under zero data retention.